**Banning every commercial site in one line**

A woodworking reference app keeps getting shop listings when users ask about joinery. The developer's shortcut is to ban `com` and `co.uk` entirely so that only hobby and club sites remain. The API refuses the configuration.

Domain lists for the `web_search` and `web_fetch` tools in Claude Managed Agents (beta header `managed-agents-2026-04-01`) cannot name a bare top-level domain or a registry suffix. That rules out `com`, `co.uk` and `gov.uk` in `blocked_domains` and in `allowed_domains` alike, with a 400 `invalid_request_error`. Each item must be a full domain such as `example.co.uk`, or a subdomain of one.

The developer can name the unwanted shops one by one:

```python
{"name": "web_search", "blocked_domains": ["example.com", "example.co.uk"]}
```

The alternative is to put the preferred club sites in `allowed_domains`, which excludes everything else. An entry takes only one of the two lists, and a list holds at most 64 domains.